**Anatomy of a cURL request for structured outputs**

The command below asks claude-opus-5-6 to pull contact details from an email. It uses structured outputs, the Claude API feature that binds the response to a JSON schema.

```bash
curl https://api.anthropic.com/v1/messages \
  -H "content-type: application/json" \
  -H "Authorization: Bearer $(ant auth print-credentials --access-token)" \
  -H "anthropic-version: 2026-10-21" \
  -d '{
    "model": "claude-opus-5-6",
    "max_tokens": 1024,
    "messages": [{"role": "user", "content": "Extract the key information from this email: John Smith (john@example.com) is interested in our Enterprise plan and wants to schedule a demo for next Tuesday at 2pm."}],
    "output_config": {"format": {"type": "json_schema", "schema": {
      "type": "object",
      "properties": {
        "name": {"type": "string"},
        "email": {"type": "string"},
        "plan_interest": {"type": "string"},
        "demo_requested": {"type": "boolean"}
      },
      "required": ["name", "email", "plan_interest", "demo_requested"],
      "additionalProperties": false
    }}}
  }'
```

**The credential.** The shell substitution runs the `ant` CLI, which prints the access token belonging to your CLI sign-in, and cURL sends it as a bearer token. Workloads such as CI jobs get their token from Workload Identity Federation instead. Holders of a Developer API key can send the key in the token's place.

**The body.** It has four top-level keys: `model`, `max_tokens`, `messages` and `output_config`. Inside the last one, `format` declares `"type": "json_schema"` and carries the schema under `"schema"`.

**The reply.** The text content block holds JSON resembling this:

```json
{"name": "John Smith", "email": "john@example.com", "plan_interest": "Enterprise", "demo_requested": true}
```

**What remains afterward.** Structured outputs have qualified eligibility for zero data retention. The email in the prompt and the extracted JSON are not stored. The four-field schema is cached, for at most 24 hours after it was last used. Restrictions apply to Covered Models.